A literature-review product lets researchers attach piles of papers and set success criteria when launching an agent. Some launches fail with 400 and others with 413, and the developer wants to catch these cases before sending.

The product creates sessions in Claude Managed Agents (beta) with `initial_events`, the events supplied at creation. The create request is rejected in these cases:

| Condition | Status |
| --- | --- |
| More than one `user.define_outcome` event | 400 |
| A `user.define_outcome` event without a `rubric` | 400 |
| More than 100 file-sourced `document` content blocks across the whole list | 400 |
| A request body over 32 MB | 413 |

The 100-block limit counts the entire list, so spreading papers over several messages doesn't avoid it. His pre-check should allow at most one outcome event, require its `rubric`, total the file-sourced documents, and measure the body size.